**Why the clinical-trial-protocol skill writes only two sections in Step 3**

Anthropic's anthropics/healthcare repository on GitHub includes a Claude Code skill, clinical-trial-protocol, that builds a preliminary clinical trial protocol in stages. Each stage is a subskill with its own instruction file, and each saves its work to files in a `waypoints` directory. The README describes the skill as token-efficient, meaning that modular development keeps it within output limits, and says that an interrupted workflow can continue from any step.

Step 3, Clinical Protocol Intervention Details, shows the approach. Its instruction file, `03-protocol-intervention.md`, limits the step to Sections 6-7 and notes that this focus is how the output stays within token limits. Those two sections are still long: the subskill generates approximately 1,200 lines of protocol content. The quality checklist lists the same figure and qualifies it with the words "appropriate for complexity".

Within that narrow scope, the instructions require completeness. Before finalizing, Claude is told to verify that Section 6 (Study Intervention) was generated with every required subsection from 6.1 to 6.6. Section 7, on discontinuation and withdrawal, must include its three subsections, 7.1, 7.2 and 7.3, the last of which deals with participants lost to follow-up.

The end of Step 3 is therefore a midpoint. Step 2 supplied the protocol foundation before it, and the protocol remains unfinished after it. Step 4 is the stage that completes the document, by adding the assessments, the statistics and the operational content. According to the README, generated protocols are not medical, legal or regulatory advice.